Claude Code has an organization setting that prevents members from creating their own personal environments hosted by Anthropic. To trace changes to this restriction, call `GET /v1/compliance/activities` in the Claude Compliance API and read the `ClaudeOrganizationSettingsUpdated` activities it returns. Within their `updates` lists, the item for this setting ends in "disabled" rather than "enabled": its type is `claude_code_personal_environments_disabled`.